An accounting firm's data-entry agent operates a desktop application and also calls a custom tool that writes reports. After the move from Claude Haiku 4.5 to Claude Sonnet 5.6, its requests fail with a 400 error. The code still sends an old streaming opt-in header.

If that header is `fine-grained-tool-streaming-2025-05-14`, it explains the failure. On Claude Sonnet 5.6, this beta header returns a 400 error when the request has a computer use or browser use toolset.

When migrating from Claude Sonnet 4.5, Claude Sonnet 4, or Claude Haiku 4.5, drop the header and replace it with a per-tool setting. Add this field to each user-defined tool that needs it, such as the report writer:

```json
"eager_input_streaming": true
```

The replacement applies to these migrations whether or not the request includes a computer use or browser use toolset.